**Telling the Claude API which batch to retrieve**

A string such as `msgbatch_013Zva2CMHLNnXjNJJKqJ2EF` is the ID of a Message Batch. When calling the Claude API's Retrieve a Message Batch endpoint, that ID goes into the URL path as the last segment, after `/v1/messages/batches/`. The endpoint has no other path parameter. In the template `GET /v1/messages/batches/{message_batch_id}`, the string parameter that holds the ID is named `message_batch_id`.